**I'm a beginner and `medium` and `low` effort sound like the same idea to me: cheaper. How do they differ on Claude Opus 4.8?**

They are both lower levels of the effort parameter, which trades intelligence for speed and cost, but they suit different jobs. On Claude Opus 4.8, `medium` is good for cost-sensitive use cases where you need to cut token usage and can accept trading off some intelligence. `low` is narrower: reserve it for short, scoped tasks and for latency-sensitive workloads that are not intelligence-sensitive. If the quality of reasoning really matters to your use case, neither is the recommended choice, since most intelligence-sensitive work should run at `high` effort or above.